The last hours of a Claude Enterprise cost or usage report can be only partly filled in. A request that starts ten days ago and has no `ending_at` runs up to the present, since the default end is whichever comes first of now and 31 days after `starting_at`. To see where the data is known to be incomplete, read the `data_refreshed_at` timestamp in the Claude Enterprise Analytics API response. Anything later is incomplete, and earlier data is not guaranteed to be complete either.